**Questions and answers: prompt caching prices and retention on Claude models**

*What are the price categories?* With prompt caching, a prompt prefix is written to a cache and read back by later requests. Each model has prices for base input, 5-minute cache writes, 1-hour cache writes, cache hits and refreshes, and output. All figures here are per million tokens.

*Why does Claude Haiku 5.5 have two sets of prices?* Its pricing depends on prompt length. Up to 100,000 tokens, a prompt costs $0.10 for base input, $0.125 for a 5-minute write, $0.20 for a 1-hour write, $0.01 for a hit and $0.50 for output. Above 100,000 tokens, the same items cost $0.50, $0.625, $1, $0.05 and $2.50.

*How do Sonnet and Opus compare?* Claude Sonnet 5.6 and Sonnet 5.5 charge $2 for input, $2.50 or $4 for writes (5-minute or 1-hour), $0.10 for hits and $10 for output. Claude Opus 5.6 and Opus 5.5 charge double on every item: $4, $5 or $8, $0.20 and $20.

*Is a cache hit on Claude Fable 5.2 more expensive than on Opus 5.6?* No, both cost $0.20. Fable 5.2 charges $8 for input, $10 and $16 for the two write durations, and $40 for output, but its hits are billed at 0.025x base input, whereas Opus 5.6 uses 0.05x.

*Does paying for a cache write mean the prompt is stored?* It does not. Prompts and Claude's outputs are not stored; only KV cache representations and cryptographic hashes stay in memory until the TTL expires, and they are then promptly deleted. The feature is eligible for zero data retention (ZDR), subject to restrictions for Covered Models.